With Enterprise Frontier Safeguards (EFS), Anthropic provides Zero Data Retention (ZDR) to eligible organizations that use Claude's most capable models, and it does so as a beta. EFS is available under the agreement that the customer has with Anthropic. Examples of the terms involved are the Internal use only terms, the Commercial Terms of Service (https://www.anthropic.com/legal/commercial-terms) and the Service Specific Terms (https://www.anthropic.com/legal/service-specific-terms).